**`pdf_data`: building the encoded string in Python**

`pdf_data` is the variable that fills the `data` field of a base64 `document` block in a Claude Messages API request. For a file on disk, it comes from three steps: open the PDF in `"rb"` (binary read) mode, run the bytes through `base64.standard_b64encode`, and decode the result as UTF-8 to get a string. The file must be a standard PDF with no password or encryption.

```python
import base64

with open("document.pdf", "rb") as f:
    pdf_data = base64.standard_b64encode(f.read()).decode("utf-8")
```

Bytes fetched over HTTP, for instance with `httpx2.get(pdf_url, follow_redirects=True).content`, are encoded the same way.